The Agent SDK Development Plugin (agent-sdk-dev, kept in the anthropics/claude-plugins-official repository) has a troubleshooting entry for TypeScript projects that show type errors right after creation. Its README first points out that `/new-sdk-app`, the plugin's command for scaffolding a new Claude Agent SDK application, already runs type checking automatically. Errors that remain after that call for two checks: confirm that the project uses the latest SDK version, and confirm that `tsconfig.json`, the TypeScript configuration file, matches what the SDK requires.